**Self-check quiz: sign-in connections, with answers**

A sign-in connection records a lasting link between an app and a user's Claude account. It is part of Sign in with Claude, a Beta Service. The questions assume sign-ins that ask only for sign-in scopes.

**1. An app reads a user's details once at sign-in and stores no refresh tokens. Does it need to manage connections?**
No. It follows the ordinary flow for signing users in. Connections matter when an app stores refresh tokens, sees a previously working refresh return an error, has to end one user's access (after a token leak, for example), or is asked whether it's linked to someone's account.

**2. How many sign-in connections can one user have with one app, and who owns them?**
One at most, owned by the user and not by an organization. The Claude Console labels it `individual`. An organization that linked the app for billing is handled as a linked customer.

**3. A linked user signs in again, this time without offline access (the approval that lets an app keep its access). Is the stored refresh token ended?**
No. The connection doesn't change, and neither do its tokens, which come from the offline-access sign-in and every refresh.

**4. A user unlinks two minutes after an ID token was issued. How long does it remain valid?**
Eight more minutes, until it expires 10 minutes after issue. The refresh token stops at once and the access token within a few minutes, whoever unlinked.

**5. Will a sign-in from six weeks ago appear on the app's User events tab?**
No, the tab covers the last 28 days. For those sign-ins it shows a Connection ID where one exists, and with the `openid` scope it shows the `sub` under **Identity**.